"Make the login safe" was all Adaeze wrote in her draft request for a hobby forum's backend. A colleague asked how many wrong guesses someone should get and how long a session should last, and she had no answer.

Numbers and rules replace that vagueness in the sample REST API prompt for Claude Code in Anthropic's guide "Scaling agentic coding across your organization". Passwords need at least 8 characters, including uppercase, lowercase, a number and a special character. Rate limiting allows 5 login attempts per 15 minutes per IP. JWT tokens, which the sample API uses for authentication, expire after 1 hour, and refresh tokens expire after 7 days.

The prompt also asks for input sanitization against XSS (cross-site scripting) and SQL injection, CORS configuration for frontend integration, and request logging for security auditing. Written this way, each line gives Adaeze something definite to check in the finished code.